Azure verification access, the setup that Anthropic's Verification Portal shows when you link a subscription, consists of two commands with different operators. The first command goes to a person who holds a Microsoft Entra role such as Cloud Application Administrator. The second is run by an owner of the subscription. When the cloud admin is not you, pass along the commands and include the directory (tenant) ID in the same handoff. Both commands should be run exactly as the portal displays them.